**What happens to script-issued tool calls when you stop the agent?**

They close, if their script is unfinished and sits on a thread that the stop reaches. This applies to Claude Managed Agents (beta) sessions with async tools, where tool calls originate in scripts authored by the agent. The unfinished scripts themselves are ended along with their calls. In Python, the event that causes this is sent as follows:

```python
client.beta.sessions.events.send(
    session.id,
    events=[{"type": "user.interrupt"}],
)
```

Its type is `user.interrupt`.